**Changing a control, key or bucket without resending everything else**

Switching a user profile's Google-managed data control on or off, or replacing the key or bucket set for one region, does not require restating the profile's other settings. Controls and regions omitted from the request keep their current state. In the beta Claude API, these changes for Claude on Google Cloud's Agent Platform go through a POST request, with the profile's ID in place of `{user_profile_id}`:

```
POST /v1/user_profiles/{user_profile_id}/providers/google/data_controls
```

This beta operation is called Update Google-Managed Data Controls.